Changing a deal's stage, its amount or its owner can be done from a conversation with Claude, and the change is written directly to the user's connected HubSpot. Updating contacts and creating new AI fields and views are possible as well. These actions come with Claap, the sales plugin in the Claude marketplace, which lets Claude act on sales data in addition to answering questions about it.